A code review agent lets Claude consult a second model on hard decisions. The developer then declared a `wait` tool so that slow test suites could finish in the background, and the very first request returned a 400 error before any test had run.

The advisor tool is supported alongside async tools on the Claude Messages API, but with a condition on the advisor's `model`. That model must itself support async tools whenever the request has the wait tool, a running result, or a late result. A running result is a `tool_result` with `status: "running"`, and a late result is a subsequent one for the same call. Having the wait tool in `tools` is enough to trigger the rule.

If the advisor's model lacks support, that explains the error. Set the advisor's `model` to one that supports async tools, checking platform availability for the supported models.